An Excel status tracker is something Claude in Claude.ai can create on request from a user's connected tools. The prompt can ask for four features: visual status indicators, cell comments that hold context from the sources and appear on hover, dropdown menus for status and priority that make updates easy, and data bars that show progress visually. It can also state the goal, for example that the tracker should make problems obvious at a glance.